A piano-practice coach lets students switch pieces mid-session, and its developer handles that by overwriting the piece's name in the system prompt. On Claude Fable 5.2, each overwrite costs the reasoning built up so far.

Preserved thinking on the Claude API ties each `thinking` block to the `system` prompt, `tools` and messages before it. Every append-only recipe for this check shares one principle: the transcript is the source of truth, and whatever the model needs to know later is added at the tail of the conversation, never written into the head.

The prompt therefore stays as first sent. When the student switches, the app appends a message stating what changed, such as "Current piece: Minuet in G (was Ode to Joy)". A mid-conversation `role: "system"` message carries system-prompt authority and invalidates nothing, and a plain one needs no beta on Claude Fable 5.2.